# The `reach` classification of a Plugin

In Anthropic's Plugins API, which is available to Claude Enterprise organizations only (not to Claude Platform organizations or to those with HIPAA readiness enabled), a Plugin has several versions over time, and claude.ai serves one of them to members. The `BetaPlugin` object returned by Create Plugin (`POST /v1/organizations/plugins`) names that version in the string field `served_version_id`. The `reach` field describes how far that served version reaches.

The field holds `"contained"`, `"privileged"` or `"remote"`, and it is `null` when the version is not classified. A `remote` version declares an MCP server, a CLI, or something that counts as one. A `privileged` version is not `remote` but has something such as a hook, a monitor, a language server or settings. A version that meets none of the conditions for those two values is `contained`.

Unreadable material rules out `contained`. Suppose a skill, command or other Markdown file could change the result, and its frontmatter or text could not be read or was past a size limit. The version then comes back as `null` or `privileged`. It comes back as `remote` if some other declaration in it makes it `remote`.

The classification also has a date attached to it in practice. It is normally worked out when the version is stored, using the rules in force at that moment. An older version can therefore show any of these:

- `null`;
- `contained`, although identical files stored today would be `privileged`, `remote` or `null`;
- `privileged`, although identical files stored today would be `contained` or `remote`.

The mismatch runs in both directions, so an older version's value may be either stricter or looser than the one that current rules would give.